**Cleaning up: I'd like to delete the KMS key block from our EFS `.tf` file. `prevent_destroy` has my back, yes?**

No, and this can destroy the key. In the Enterprise Frontier Safeguards (EFS) Terraform file, `prevent_destroy` marks the KMS key, the bucket, its settings and its policy. Terraform refuses any plan that deletes or replaces them, `terraform destroy` included, but only as long as their blocks are in the file. Delete a block and the next apply destroys what it described.

To keep these resources while no longer managing them with Terraform, first run `terraform state rm` on each of them.